Before work goes out to a customer or a supplier, a person is meant to review it. Anthropic's Claude changelog describes this human review as the point where the skills of its manufacturing plugin are built to end. The plugin in question is Claude for Manufacturing, which prepares drafts of quotes, quality reports, and supplier requests on Team and Enterprise plans.